"Does this mean I'm stuck at one level now?" a mobile developer asks in his team's chat, after hearing that the company's admin has restricted effort in Claude Code. He often chooses a low level for small edits and wants to keep doing so.

He can. The admin used `maxEffortLevel`, a Claude Code setting that acts as a ceiling on the effort level. It limits how high the level can go, and it doesn't fix everyone at a single value. Anthropic's changelog says so directly: "Users can still pick a lower level." Admins set the cap to keep spend predictable, either at the top level of the settings or per model under `modelSettings`. For his small edits, the developer goes on selecting an effort level below the cap as before.